**An allowlist for a shared gateway**

Several game studios under one publisher share an internal gateway to the Claude API. Its maintainer wants requests for reasoning before the answer to go only to models that can do it. The feature is thinking, and these model IDs support it:

- Fable: `claude-fable-5-2`, `claude-fable-5-1`, `claude-fable-5`
- Mythos: `claude-mythos-5-2`, `claude-mythos-5-1`, `claude-mythos-5`, `claude-mythos-preview`
- Opus: `claude-opus-5-6`, `claude-opus-5-5`, `claude-opus-5`, `claude-opus-4-8`, `claude-opus-4-7`, `claude-opus-4-6`, `claude-opus-4-5-20251101`
- Sonnet: `claude-sonnet-5-6`, `claude-sonnet-5-5`, `claude-sonnet-5`, `claude-sonnet-4-6`
- Haiku: `claude-haiku-5-5`, `claude-haiku-4-5-20251001`

That makes twenty IDs. Two of them carry a date suffix, `claude-opus-4-5-20251101` and `claude-haiku-4-5-20251001`, and the allowlist should hold those strings in full. Being on the list means that a model supports thinking. What each model does with each value of the `thinking` field is a separate matter, covered in the thinking configuration reference.